Downloaded content from the Claude API can land in a file on disk or in any other .NET `Stream`, and the steps in the Anthropic C# SDK are the same for both. Three objects are involved, all under `using` declarations: the response, the stream of its content and the destination stream. In this example, `client` is an `AnthropicClient`, `parameters` is a `FileDownloadParams` with `FileID` set, and `path` is the target location.

```csharp
using var response = await client.Files.Download(parameters);
using var contentStream = await response.ReadAsStream();
using var fileStream = File.Open(path, FileMode.Create);
await contentStream.CopyToAsync(fileStream); // Or any other Stream
```

The transfer itself is done by `CopyToAsync`.